The Unblocked plugin on the Claude marketplace lists two tools under the "Tools" heading of its page:

```
context_research
context_get_urls
```

Both names begin with the prefix `context_`. Unblocked describes itself as the context layer for agentic software development, reasoning across a team's code, conversations, issues, docs, product and production systems, and these two tools are the ones its marketplace page shows.